**Q: I've been thinking of a Managed Agents session as a fire-and-forget request that leaves nothing behind. Wrong mental model?**

Yes, that model is off. A session in Claude Managed Agents (beta) is a stateful resource, and its transcript persists until you delete it. Removing it is the developer's action.

This holds for outcome-oriented sessions too, meaning sessions where the agent iterates until a grader confirms that the work meets a rubric. After the final evaluation, the session retains the history of that outcome, and you can continue it as a conversation or start a new outcome in it.

On data handling, Managed Agents outcomes are not eligible for zero data retention (ZDR), except for self-hosted Managed Agents under Legacy ZDR.